**`anthropic-version` and the other headers of a cURL Messages API call**

`anthropic-version: 2026-10-21` is one of three headers in this SDK-free request to the Claude Messages API. `Authorization` carries a bearer token, which the `ant` CLI prints through `ant auth print-credentials --access-token`, and `content-type` declares a JSON body.

```bash
curl https://api.anthropic.com/v1/messages \
  -H "Authorization: Bearer $(ant auth print-credentials --access-token)" \
  -H "anthropic-version: 2026-10-21" \
  -H "content-type: application/json" \
  -d '{
    "model": "claude-opus-5-6",
    "max_tokens": 1024,
    "messages": [{"role": "user", "content": "Hello, Claude"}]
  }'
```

The body selects Claude Opus 5.6, sets `max_tokens` to 1024, and holds one user message.